Kwame wrapped his Claude Fable 5 call in `try`/`except`, expecting an error whenever no model would answer. In testing, a request that every model turned down reached the user as an ordinary response, and his friendly error message never appeared.

His client uses the Anthropic SDK's refusal-fallback middleware. It retries a turn with `stop_reason: "refusal"` on the next model in its fallback list, and continues down the chain if that model also refuses. If every entry refuses, it surfaces the original refusal rather than raising, so the check belongs on `stop_reason`. In Python:

```python
from anthropic import Anthropic, BetaFallbackState, BetaRefusalFallbackMiddleware

client = Anthropic(
    middleware=[BetaRefusalFallbackMiddleware([{"model": "claude-opus-4-8"}])],
)
state = BetaFallbackState()

with state:
    message = client.beta.messages.create(
        model="claude-fable-5",
        max_tokens=1024,
        messages=[{"role": "user", "content": "Hello, Claude"}],
    )

if message.stop_reason == "refusal":
    print("No model in the chain accepted this request.")
```

Here the list holds only Claude Opus 4.8, so the message prints when both Fable 5 and Opus 4.8 refuse.